A ferry company's timetable chatbot runs in staging and in production from the same build. The on-call engineer would like tracing of Claude requests to behave differently in each place without waiting for a code release.

The Anthropic SDK reads four environment variables for its OpenTelemetry spans, the trace records it emits per request:

- `ANTHROPIC_OPEN_TELEMETRY=false` turns spans off.
- `ANTHROPIC_OPEN_TELEMETRY_PROPAGATION=false` stops the trace context and baggage headers, while spans continue. The propagation option exists in every SDK except C#.
- `ANTHROPIC_OPEN_TELEMETRY_TRACES_CONTENT_MODE=content` adds prompts and responses to spans.
- `ANTHROPIC_OPEN_TELEMETRY_TRACES_MAX_CONTENT_BYTES` changes the content limit of each span.

She could set the content variable in staging only. First she should check how the chatbot's Python code builds its client: if it passes `open_telemetry`, that argument overrides these variables as a whole, and any nested key it omits takes its default.